**Worked Example: A Tier 1 SDK Maintainer Plans for an MCP Release**

A maintainer of a Tier 1 SDK for the Model Context Protocol (MCP) is scheduling work under SEP-3398, the release-cycle proposal accepted on 2026-10-14. Tier 1 is the SDK tier expected to support a specification before its release.

**The horizon.** Specification releases arrive every six months, which gives her a regular period to plan against. Cycles run eight months, so roadmap planning for the next release takes place while the current one is stabilizing.

**When to start.** A feature SEP is accepted, and she begins implementing it. Early implementation reduces the risk of specification or conformance work spilling into stabilization. Her SDK being unfinished does not by itself block the SEP, because finalization is not conditional on every SDK implementing it.

**What she targets.** At soft freeze, only SEPs that are Final and merged are in scope. A second proposal is accepted but unmerged, so it moves to a later cycle. She now has a concrete specification to implement and test.

**Her milestones.** She publishes a beta 1.5 months before release and stable support before the specification is published. An extension and an experimental feature appear on her backlog, and neither falls under mandatory tier coverage. If she missed a milestone, her tier would not change automatically, since tier assignment keeps its existing procedures.

**What she tells users.** SEP-3398 itself requires nothing of their deployed clients and servers. It changes contribution and release processes only, leaves protocol messages, schema and version negotiation untouched, and keeps existing date-based specification versions valid.